**Dated tool versions added to the Python SDK in June 2026**

Two tools received newer dated versions in the Anthropic Python SDK during June 2026. For fetching web content, version 0.113.0 (2026-06-29) brought the web fetch tool dated 20260318. For executing code, version 0.110.0 (2026-06-18) had already brought the tool identified as `code_execution_20260120`.